**Making every tech lead's RFC arrive in the same shape**

Architecture review should spend its time on the decision and not on formatting, which is easier when all RFCs (design proposals) share one shape. A team using Claude Cowork gets there by capturing its template, its prior-art sources and its reviewers' standing questions in one skill and sharing that skill. Building it takes a few minutes of conversation: ask Claude to turn the current task into a new skill, or to apply your feedback to the Engineering plugin's `/system-design`. From then on, it runs with your standards.